# Before you escalate: which External Storage failures need Anthropic?

Setting up External Storage (customer-owned storage for Enterprise Frontier Safeguards, in beta) through the Admin API can fail in ways that you can fix and in ways that need your Anthropic account team. Use this checklist to tell them apart.

**All setup requests fail.** Confirm three things yourself:

- [ ] Your organization has access to Enterprise Frontier Safeguards.
- [ ] Each request sends the beta header.
- [ ] If you use an access token, it has the `org:admin` scope.

Attach and detach requests that lack the header complain that `inference_data_privacy` isn't a valid field. Escalate if that message appears despite access and the header.

**Activating an Amazon S3 bucket reports `already_registered` in `failed_checks`.** Either another Anthropic organization, possibly a deleted one, has used part of this setup, or the bucket name is in use in a different AWS account.

- [ ] If another organization has used your AWS account, keep the account, verify that you deployed the setup file for this bucket, and activate again.
- [ ] If that fails, or no other organization has used the account, register a new bucket name with its own key and roles.

Escalate when the new bucket fails identically.

**Attach rejects the bucket in `transcripts_storage`.** The 400 error changes nothing, so a `safeguards_storage` in that request remains unattached too. Escalate at once if `check` is `already_registered` or the error says storage can't be attached for transcripts yet. The `transcripts_support` check has provider-specific handling. For any other check, fix what its `message` says and resend.

**Attach returns `approval_required`.** This one depends on Anthropic: it concerns Anthropic's approval to turn off Anthropic Human Review, which belongs to setting up Enterprise Frontier Safeguards on Claude Platform.